**Q: MCP prompts: who fires them?**

The user does. In MCP (Model Context Protocol), prompts are the user-controlled primitive. A prompt here is a predefined workflow, and it is triggered by a user action. The person using your app decides when to run it through a UI interaction, such as clicking a button, selecting a menu item or entering a slash command. This sets prompts apart from the other two core server primitives. Tools are called when Claude decides to call them, and resources are fetched when your application code decides to fetch them. A prompt runs when the user chooses to start it.